**Only for budgets, or other planning too?**

*I saw someone use Claude to chart three budget outcomes next to each other. I assume that's a finance-only thing? My question is about staffing.*

It isn't limited to budgets. Asking Claude in a Claude app chat to lay scenarios out side by side works for any question with several possible futures, and staffing plans and program expansion are both good fits. The pattern carries over: describe your current situation, name what might change, list the scenarios and ask to see them "side by side." It suits cases where you're weighing something like three futures and need to see which one hurts.